**Where did that method go? Finding Admin API calls in Python**

Several Admin API tasks sit under a different name than a developer first tries. All of them start from `client.beta.organization`, present in SDK releases from August 26, 2026 on.

**"I want my organization's details."** Call `client.beta.organization.retrieve()` directly on the accessor, with no sub-resource. Other SDK languages follow the same shape with their own spelling; Go writes this one as `Organization.Get(ctx)`.

**"I'm looking for a way to turn off or rename an API key."** Both are fields on the update call:

```python
client.beta.organization.api_keys.update("apikey_...", status="inactive", name="New Key Name")
```

**"The rate limit report covers the organization, but I care about one workspace."** There are two lists. The workspace report hangs off `workspaces` and takes the workspace ID:

```python
client.beta.organization.rate_limits.list(model="claude-opus-5-6")
client.beta.organization.workspaces.rate_limits.list("wrkspc_...")
```

To narrow a report, add the optional `model` or `group_type` filter.

**"I registered my encryption key, but how do I attach it?"** A customer-managed encryption key (CMEK) is registered and validated under `external_keys`, and the attachment is made on the workspace:

```python
key = client.beta.organization.external_keys.create(
    display_name="prod-key", geo="us",
    provider_config={"type": "aws", "kms_arn": "arn:aws:kms:..."},
)
client.beta.organization.external_keys.validate(key.id)
client.beta.organization.workspaces.update("wrkspc_...", external_key_id=key.id)
```

**"I'm on Claude Platform on AWS and can't find the validation."** CMEK setup on that platform has no validate step, and it uses a different client from the one shown here.